**`aiplatform.customJobs.create` and Claude Tag**

`aiplatform.customJobs.create` lets its holder run a custom training job on Google Cloud, and Claude could do so even without `iam.serviceAccounts.actAs`. The **Agent Platform User** role (`roles/aiplatform.user`) includes this permission along with others that run code. In a Claude Tag Google Cloud identity connection, keep it away from both the federated identity and the service account, because such code could obtain a Google credential that works outside Claude. When the goal is only to let Claude call models, grant a custom role containing `aiplatform.endpoints.predict` instead.